**Decision guide: bookmark, remind, schedule, pin or star in Zoom Team Chat**

The Zoom Team Chat API treats bookmarks, reminders, scheduled messages, pinned messages and stars as separate features with separate paths. The choices below follow team-chat.md, the endpoint inventory in the Zoom plugin of anthropics/knowledge-work-plugins, and every path is relative to `https://api.zoom.us/v2`.

**If the task concerns bookmarks,** use `/chat/messages/bookmarks`. One PATCH operation, `addOrRemoveABookmark`, handles both adding and removing. GET lists the bookmarks through `fetchBookmarks`.

**If it concerns a reminder on a message,** use the Chat Reminder tag. POST `/chat/messages/{messageId}/reminder` creates the reminder (`createReminderForMessage`), and DELETE on that path removes it (`deleteReminderForMessage`). The list sits elsewhere, at GET `/chat/reminder` (`listReminders`).

**If it concerns scheduled messages,** GET `/chat/messages/schedule` lists them (`listScheduledMessages`). Deleting one takes a `draftId`: DELETE `/chat/messages/schedule/{draftId}` (`deleteScheduleMessage`).

**If it concerns pinned, forwarded or channel messages,** the Chat Messages tag offers GET `/chat/channels/{channelId}/pinned` for a channel's pinned history messages (`listChannelPinnedMessages`) and GET `/chat/forwarded_message/{forwardId}` for a forwarded message (`getForwardedMessage`). Operations on a channel's message go through PATCH `/chat/channel/message/events` (`PerformMessageOfChannel`).

**If the target is a channel or a contact user rather than a message,** turn to the two-operation Chat Sessions tag. PATCH `/chat/users/{userId}/events` stars or unstars a channel or contact user (`starUnstarChannelContact`), while GET `/chat/users/{userId}/sessions` lists a user's chat sessions (`getChatSessions`).